**Processes killed, pod still `Terminating`: wait or act?**

This is a trade-off on Kubernetes deployments of self-hosted Claude Managed Agents. Waiting means the sandbox's code may keep running, and on a node that isn't `Ready` nothing limits how long. Acting means ending every other pod on the node, letting those pods' commands possibly run again, and holding up each session there until the node gets repaired or deleted. Operators who can't wait must not delete the node before the action itself, which is powering off the node's machine.